**Sending a message without interrupting Claude's turn**

In Claude Code v2.1.247 or later, Ctrl+X Enter sends a message that waits: if Claude is busy, the message goes into the queue and the running turn is never interrupted. A highlighted autocomplete suggestion does not stop the draft from being submitted, which sets this shortcut apart from Enter (`chat:submit`). The `Chat` context action behind Ctrl+X Enter is `chat:queueSubmit`.